Windsor.ai for CRM is a Claude marketplace plugin whose listing describes several ways of changing Salesforce data from Claude. It can create, update and delete Salesforce records. For bulk work, it can update records or upsert them, an upsert being an operation that updates an existing record or creates a missing one. The plugin can also convert leads. It reaches Salesforce through Windsor.ai.